**For a multiagent session, allowing only the main agent's ID on the MCP server should be enough, shouldn't it?**

Not if other agents call the server. With workload authorization grants, a request-only Claude Managed Agents beta in which agents call an OAuth-protected MCP server as themselves, an agent ID list must include every agent that calls the server in a multiagent session. An inline agent needs no separate entry, since it uses the identity of the session's agent.

If the server asks for a workspace ID, give the ID of the workspace where the sessions run. It covers every current and future agent in that workspace.

Once your issuer URL is registered and the agents have access, reference the vault holding the `wag` credential at session creation, as with any other vault.